**Checking a signup form without clicking through it yourself**

After every change to her bakery's ordering site, Wen opens the browser, fills in the signup form, and types a description of what she saw back into Claude Code. She wants Claude involved in the browser part of the work too, because relaying results by hand is slow.

Claude Code has a Chrome browser integration meant for web automation and testing, and the `--chrome` command-line flag enables it. Wen adds the flag when she launches Claude Code from her project folder:

```bash
claude --chrome
```

The flag needs no value. Once the interactive session starts with the Chrome integration enabled, she can ask Claude for web testing or web automation work, such as testing the signup form she has just edited.